**Tutorial: cleaning page text in a TypeScript browser driver**

Suppose the pages that your agent reads are full of repeated menu text, and you want it stripped before Claude sees it. With the browser toolset, in beta in Anthropic's TypeScript SDK, the place for this is an override of `execute` on the driver, the class that operates the browser. Here `MyBrowser` is your subclass of `BetaAbstractBrowserToolset20260801`, and `stripMenus` and `log` are yours.

The types come from two paths: the context type from the toolsets helper, and the member name and input types from the beta resources.

```typescript
import type { BetaToolsetCallContext } from "@anthropic-ai/sdk/helpers/beta/toolsets";
import type {
  BetaBrowserMemberInput,
  BetaBrowserMemberName
} from "@anthropic-ai/sdk/resources/beta";

class TidyBrowser extends MyBrowser {
  protected override async execute(
    ctx: BetaToolsetCallContext,
    name: BetaBrowserMemberName,
    input: BetaBrowserMemberInput
  ) {
    const result = await super.execute(ctx, name, input);
    log.info(`${ctx.toolUse?.id ?? "-"} ${name}`);
    return name === "get_page_text" ? stripMenus(result as string) : result;
  }
}
```

Everything below the awaited parent call receives the result and is free to return a different one. The call's ID is at `ctx.toolUse?.id`. If the hook should refuse a call, it throws `ToolError`.

One step remains before use. Members are the actions offered to Claude, and a class that overrides `execute` is taken to implement them all. Claude would be offered every member that is on by default, even those that `MyBrowser` has no code for. Switch these off through `configs` in the options object, naming only the members that change. If `MyBrowser` lacks `zoom` and `find`, for instance:

```typescript
const browser = new TidyBrowser(backend, {
  configs: { zoom: { enabled: false }, find: { enabled: false } }
});
```